**What forces a complete prompt-cache rebuild**

If a Claude API request loses its tools cache, its system cache and its messages cache all at once, two causes apply regardless of which model is in use. One is sending the request to a different model than before. The other is an edit to the `tools` list, which renders first in the prompt; a list with the same tools in a new order counts as an edit. No other change has this total effect across every model, so a model switch and a tool-definition change are the first suspects.